**Why a running Managed Agents session cannot be archived yet**

Archiving a Claude Managed Agents session requires interrupting it first if it is still at work, since an archive is not permitted while the session is `running`. Once archived, a session shows the same state as one that hit an unrecoverable error: `terminated`. A session that simply finished its run goes back to waiting, which is also where a new session begins when it was created with no `initial_events`; that state is `idle`. Together with `rescheduling`, these make up the four session statuses.